**Q: Working groups often have vague goals. Does the MCP SDK Working Group have anything concrete it's measured against?**

Yes, the Model Context Protocol SDK Working Group has three success criteria. First, all official MCP SDKs have a published tier under the SDK Tiering System and a passing conformance run on their default branch. Second, Tier-1 SDKs ship support for each released specification version within the timeline that their tier requires. Third, decisions to advance or relegate an SDK's tier are recorded, with their rationale, in GitHub Discussions.

Note the difference in coverage: the first criterion applies to every official SDK, while the second names only Tier-1 SDKs.